# Comparing the Tool Groups of the Cloze MCP Server

The Cloze MCP Server, offered through the Cloze MCP listing in the Claude Marketplace, provides a set of tools, meaning named operations. Sorted by name, they fall into three groups: person tools, project tools and a remainder that shares neither prefix.

## Person tools and project tools

These two groups are the same size, with seven tools each, and they mirror one another. Every suffix that follows `person_` also follows `project_`.

| Suffix | Person tool | Project tool |
|---|---|---|
| add | `person_add` | `project_add` |
| change | `person_change` | `project_change` |
| count | `person_count` | `project_count` |
| find | `person_find` | `project_find` |
| find_steps | `person_find_steps` | `project_find_steps` |
| tags | `person_tags` | `project_tags` |
| views | `person_views` | `project_views` |

Neither group has a tool name that lacks a counterpart in the other. Someone who remembers the seven suffixes can therefore write out all 14 names.

## The remaining six

The third group is smaller by one and has no common prefix. Its members are `about_me`, `add_note`, `add_todo`, `full_content`, `save_draft` and `timeline`.

Word order also separates this group from the first two. In the person and project tools, the noun comes first, as in `person_add` and `project_add`. In `add_note`, `add_todo` and `save_draft`, the verb leads and the noun follows.